**One division's data has to be completely walled off from the rest of our company. Which retention option in Claude Enterprise handles that?**

None of them, because retention solves a different problem. The retention setting determines how long conversation content is kept before it's deleted, and a single window applies across the whole organization. It doesn't partition data between groups. If part of your company's data must be fully separated from everything else, the real question is whether that part needs its own separate organization in Claude Enterprise. Take the requirement back to your decision about organization structure and settle it there, instead of trying to approximate the separation by adjusting a retention window.